Claude Code handles work at two scales, according to Anthropic's product page for the tool. At the routine end are tasks such as bug fixes and testing. At the larger end are jobs such as refactors and new features, which Anthropic describes as long-running and asynchronous. The same tool is presented as covering both the small, everyday tasks and the extended ones.